**I've been using Claude projects for a while and tend to split files by type: one project for survey data, another for customer feedback, a third for competitor notes. They're all about the same research topic. Should I keep them apart?**

For material on the same topic, put it together. Keeping related files in the same Claude project helps Claude draw connections between them. Each project is a self-contained workspace with its own knowledge base, and a conversation in a project has access to that project's uploaded documents. A single research project holding your user research data, customer feedback and competitive review gives Claude the related material side by side when you ask it to synthesize sources or draft a report.